Ranked findings, with a fix attached to each one, are the output of the agent that the Abo Fles plugin uses to look for bugs, risks and gaps and to compare options. On the plugin's Claude marketplace listing, this agent sits on the side called Analyse and goes by the identifier `abofles-analyst`.